How can a monitor tell a patient agent from a broken machine? A metal-fabrication shop runs a quoting agent on its own hardware, and both cases look like "waiting for you."

For Claude Managed Agents on a self-hosted sandbox, the test is whether anything is left to answer. When `session.status_idle` arrives with `stop_reason.type` `requires_action`, look for a pending call among these events:

- `agent.tool_use` with `evaluated_permission === 'ask'`
- `agent.mcp_tool_use` with `evaluated_permission === 'ask'`
- `agent.custom_tool_use`

If one is pending, the wait is ordinary and the client responds to it. If none is, the worker failed the work item it had claimed. The typical cause is a memory-store mount error, which is logged only on the worker host, so that machine's logs are where to look. The monitor should raise the problem instead of looping; after the host is fixed, `user.interrupt` re-queues the work.